**We already buy software through AWS Marketplace. If we get Claude there, does it come FedRAMP authorized?**

No. Claude Enterprise and Claude Platform on AWS, which is the Claude API with AWS billing, are both available on AWS Marketplace. Neither one is FedRAMP authorized, and Anthropic states that buying through AWS Marketplace doesn't change a product's authorization. The marketplace is a way to purchase, and the product keeps the status it had. Claude Platform on AWS is also a different route from Claude through Amazon Bedrock in AWS GovCloud, which is FedRAMP High. An agency that requires FedRAMP compliance must use Claude for Government, Bedrock in GovCloud, or Google Cloud Vertex AI with Assured Workloads.